**Q: What can I slice cost by, and how many slices at once?**

On the Claude API's beta endpoint `GET /v1/organizations/analytics/cost` (Get Cost By Dimension), the `group_by[]` parameter accepts at most 5 dimensions, not counting `cost_type` and `token_type`. Five other dimensions plus those two is therefore allowed.

Available dimensions include `actor`, `actor_type`, `agent_id`, `api_key_id`, `claude_project_id`, `claude_tag_category`, `claude_tag_user_id`, `context_window`, `cost_type`, `deployment_id`, `environment_id`, `inference_geo`, `model`, `organization_id`, `product`, `rbac_group_id`, `service_tier`, `session_id`, `slack_channel_id`, `speed` and `token_type`. Repeat the parameter once per dimension:

```
GET /v1/organizations/analytics/cost?starting_at=2026-03-01T00:00:00Z&group_by[]=model&group_by[]=service_tier&group_by[]=cost_type
```